**Claude's Plugins for Legal Practice Areas**

A Claude plugin is a single installable package that bundles skills (reusable, encoded workflows), subagents (narrowly scoped helper agents) and connectors (links to a data source) for one practice area. Because lawyers differ in expertise and focus, Anthropic's guide *Claude for the legal industry* lists twelve plugins designed for legal professionals. Nine are named for an area of practice: Commercial Legal, Corporate Legal, Employment Legal, Privacy Legal, Product Legal, Regulatory Legal, AI Governance Legal, IP Legal and Litigation Legal. Two serve legal education, namely Law Student and Legal Clinic. The twelfth is Legal Builder Hub.

Legal Builder Hub differs from the rest in that it manages other people's skills. It finds community-built legal skills in registries like Lawvable, then reviews, installs and updates them. Every install goes through three checks: a security review, a license gate and a freshness check. Anthropic describes the plugin as "the trust layer for the open legal skills ecosystem."

The guide also states where these roles run and who stays in charge. Each role can run as a plugin in Claude Cowork, the desktop application where Claude works across local files and connected apps, and in the Microsoft 365 add-ins. This is desktop use with a human in the loop. Lawyers remain in the workflow, and they review and approve the agent's outputs before anything moves downstream.